Agent Skills are organized folders of instructions, scripts and resources, built around a SKILL.md file, that agents discover and load on demand. Anthropic published the format as an open standard in December 2025. According to Anthropic, as of September 2026, 1 million skills had been published and nearly 280 million had been installed.